Teachers report that lesson plans from a Rust-based planning tool sometimes break off halfway through the final activity. As a stopgap, the developer checks whether the last character is a full stop.

A dependable signal exists in the Claude API response. `max_tokens` is the output limit passed as the third argument of `MessageCreateParams::new`, and a reply truncated by it has `message.stop_reason` equal to `Some(StopReason::MaxTokens)` in the beta Rust SDK. The remedy is a higher `max_tokens`. A typical `match` deals with `Refusal` and `MaxTokens` first and prints the text in the `_` arm:

```rust
use anthropic::types::messages::{MessageCreateParams, MessageParam, StopReason};

let params = MessageCreateParams::new(
    "claude-opus-5-6",
    [MessageParam::user("Plan a week of lessons on fractions")],
    16000, // max_tokens
);
let message = client.messages().create(&params).await?;

match message.stop_reason {
    Some(StopReason::Refusal) => eprintln!("Refused: {:?}", message.stop_details),
    Some(StopReason::MaxTokens) => eprintln!("Cut off: raise max_tokens"),
    _ => println!("{}", message.text()),
}
```